A research IT administrator is preparing a laptop for a study team that wants software help estimating how many participants a trial needs. The team will use the clinical-trial-protocol skill from Anthropic's anthropics/healthcare GitHub repository, and that skill lists Python dependencies as required for Step 2, the step that generates protocol sections 1-6. The administrator installs them with one command:

```bash
pip install -r requirements.txt
```

There are two dependencies: scipy >= 1.11.0 for statistical calculations and numpy >= 1.24.0 for numerical operations. Their stated purpose is accurate statistical sample size calculations for clinical protocols. The skill's README adds a warning that the team should keep in mind: generated protocols do not substitute for professional biostatistician review.